**Why can't I see the agent's model requests in my Managed Agents SDK spans?**

*OpenTelemetry is working in the Anthropic SDK, and I can see the events I send to the session. What the agent does afterward is a blank, though. Did I misconfigure something?*

Probably not; you are looking at one of two kinds of tracing. SDK tracing runs in your application and covers the requests your code sends. API tracing is the separate OpenTelemetry feature that gives observability into the Claude API. For Managed Agents, it covers the session and the agent's work inside it, such as model requests and the tools that the API runs. Set up API tracing to fill that gap. One exception is a self-hosted sandbox, where your sandbox runs the tools and their spans come from the SDK.